A tech lead at a mobile game studio has a growing queue of proposed code changes on GitHub. Some contain bugs that reviewers miss, and others sit for days in an almost finished state. She wants help with both problems, and her studio is on the Claude Team plan.

Anthropic's Claude Code product page names one feature for each. Code Review checks pull requests, the proposed changes awaiting review, for bugs. Claude Ship helps get pull requests ready to merge, and it is in beta.

Both come with the same conditions: they are for Team and Enterprise plans using GitHub. The studio meets both, since it has a Team plan and keeps its code on GitHub. The tech lead should tell her developers that Claude Ship is a beta feature.